**Memory in Claude Tag**

Claude Tag learns from the feedback people give it while working in a channel. Each piece of feedback lands in one of two places: memory or channel instructions. Channel instructions are rules a person writes deliberately; Claude reads them in every new thread. Memory is written by Claude, either on its own initiative or when someone asks, and it is advisory. Instructions outrank it.

Memory consists of *memory notes*, which Claude can use in later threads. When Claude learns something that should still apply after the current thread ends, it writes a note without being asked. Typical subjects are a preference, a convention, who owns what, or a correction. Anyone in the channel can also ask Claude to add a note, correct one, or remove one.

Notes come in two kinds, which differ in reach.

*Channel notes* belong to a single channel, and Claude uses them in later threads in that channel only. Every public channel and every private channel has its own set. A direct message (DM) has its own notes as well, for that user alone.

*Workspace notes* cover the whole workspace. An organization-wide naming rule is a typical example. Claude adds workspace notes only from public channels, yet it can use them in every channel, private ones included. Claude is designed to save at this level only what passes two tests: the information is useful in every channel, and no channel would mind everyone in the workspace reading it.

A convention recorded in one team's channel notes therefore shapes later threads in that channel and nowhere else, while a naming rule held in the workspace notes is available to Claude wherever it works in the workspace.